**Analytics behaving differently inside a hosted setup**

Kenji builds an internal developer workspace that launches Claude Code and manages its model provider on the user's behalf, with requests going to Bedrock. He had noted that analytics switched themselves off in this arrangement, and after an update in May 2026 his note no longer matched what he saw.

His setup is a host-managed deployment, the kind identified by the `CLAUDE_CODE_PROVIDER_MANAGED_BY_HOST` environment variable. Claude Code 2.1.126 (May 1, 2026) changed how these deployments behaved: they stopped automatically disabling analytics on Bedrock, Vertex and Foundry.

The change was stated for host-managed deployments specifically. Kenji corrects his runbook to say that, from 2.1.126, running on one of those three providers under `CLAUDE_CODE_PROVIDER_MANAGED_BY_HOST` no longer turned analytics off automatically.